A coding assistant built on the Claude Messages API may need its automatic conversation summaries to retain code snippets, variable names and technical decisions. With threshold compaction (beta, header `compact-2026-01-12`), the developer can write the summarization prompt. The new text takes the place of the default prompt entirely, so nothing from the default is combined with it. The field is `instructions` on the `compact_20260112` edit, or `Instructions` in C# and Go. In Python:

```python
context_management = {
    "edits": [
        {
            "type": "compact_20260112",
            "instructions": "Focus on preserving code snippets, variable names, and technical decisions.",
        }
    ]
}
```